An assistant corporate secretary rushed through setting up her assistant between meetings. She skipped one question and had no sample document to upload for one of her practice areas. She wonders whether those gaps will be left unnoticed.

The cold-start-interview skill in the corporate-legal plugin of Anthropic's claude-for-legal repository tells Claude to re-read the practice profile, the config file recording her team's approach, before finishing. The quality check has three parts:

- Any section still showing a placeholder because the answer was skipped or vague gets asked again.
- Any active module (a practice area she switched on) with no seed document, meaning an example file from her own work, is noted, and she is asked to provide one when available.
- The `*Active modules:*` line at the top of the plugin config is updated to list exactly which modules are on.